`--fork-session` is the Claude Code CLI flag that branches a session from the command line. Branching means continuing in a copy of the conversation while the original stays intact. The flag is combined with `--continue`, which picks the most recent session in the current directory, or with `--resume`, which picks a session you specify or select:

```bash
claude --continue --fork-session
```

The forked session gets its own session ID and appears as a separate row in the session picker.